**All our child organizations use the same `cost_code` key. Can one call from the top level roll up spend by that tag?**

No, even matching key names don't help. Each organization has its own tags, so the Claude usage and cost endpoints (beta, header `analytics-usage-cost-2026-08-24`) return a `400` error when a parent organization's key groups or filters by project tag. The same rule covers chat and session tags, which use `claude_apps` in place of `claude_project`.

Send the request once per child organization, with that child's Analytics API key:

```
group_by[]=tags.claude_project[cost_code]
```

The parent key does report across child organizations, and it can group by `claude_project_id` if every organization that the request reads has access to project tags.